**Decision guide: how Qonto chose a provider and a model for each agent step**

Qonto, a European financial services company, built AI agents that operate inside customers' bank accounts. Anthropic's customer case study shows the order in which it weighed its choices.

**1. Is the provider compliant?** This question came first. Sophie Cornay, Business Unit Manager of Qonto's AI Lab, said that as a financial institution Qonto needs to work with compliant providers. In her words, "Security is the foundational layer, and then it's about performance." Qonto accessed Claude through Amazon Bedrock, with GDPR and EU AI Act compliance handled at the provider level.

**2. Does the model do the agents' actual jobs well?** Qonto defined performance by three things: pulling accurate answers out of a customer's transaction data, calling Qonto's systems to prepare a transfer or draft an invoice, and responding fast enough for a conversation inside the app. The case study adds that Claude stood out for how well it integrates with Amazon Bedrock, from structured outputs and prompt caching to quota management.

**3. How complex is the step?** Qonto routed by complexity, sending each step to a model on the basis of latency, performance and cost.

| Kind of work | Models Qonto used |
|---|---|
| Complex missions | Claude Opus 4.5 and Sonnet |
| Simpler steps | Smaller models, including Haiku |

**4. Has a new model been released?** Every new release triggered fresh evals, meaning tests of model performance, so that each use case stayed on the best model.